**Who and what you need for tunneled MCP sign-in**

Look for the authorization server's metadata first; `/.well-known/openid-configuration` and `/.well-known/oauth-authorization-server` are the usual locations. Next, line up someone with the Owner or Primary Owner role in Claude Enterprise, since an Owner adds the connector for the MCP server. Finally, confirm that your Helm or Docker Compose tunnel is running, already routes to that MCP server, and has a configuration you're able to change. These three items are the prerequisites for setting up OAuth sign-in through an MCP tunnel.